# What `toolPolicy` can and cannot allow on the Claude Desktop GitHub connector from v4.29.0

Claude Desktop v4.29.0 (2026-10-27) moved its managed GitHub connector, `server: "github"` in `managedMcpServers`, to github-mcp-server v2.0.2. The new change-making tools in that version prompt on each call until a `toolPolicy` key allows them, either by name or through `"*"`. One existing tool lost that route: it prompts every time regardless of policy, is refused when Claude has no way to show a prompt, and can still be blocked through `toolPolicy`. That tool is `pull_request_review_write`.